When a production PHP service handles a request with Claude Managed Agents, its job at that moment is to open a session against an agent ID saved earlier. Creating the agent is a different step that happens beforehand, during setup. A team that has to provision agents programmatically can do so in code, and the call to keep out of the request handler is `$client->beta->agents->create()`.

```php
// Request path: start a session only, with no agents->create call
$session = $client->beta->sessions->create(
    agent: $storedAgentId,
    environmentID: $storedEnvironmentId,
);
```